Kwame works at a small startup and is on one side of a Model Context Protocol (MCP) Working Group dispute that has just been sent up for a ruling. The engineer on the other side works at a large company, and Kwame worries that someone from that company will decide the outcome.

SEP-2149 (MCP Group Governance and Charter Template, Final, created 2025-01-15) addresses this. Once a Lead escalates, the Core Maintainer group designates one Core Maintainer, an org-wide MCP contributor role, to resolve the issue and report back to the group. That person should not share organizational affiliation with the parties involved.

The designated Core Maintainer then does one of three things: provides binding guidance, requests more information, or recommends that the full Core Maintainer group deliberate. Kwame can expect a ruling, a request for more detail, or referral to the whole group.